**Test plan: expected IAM outcomes for a caller with Claude User**

Scope: Claude Models on Google Cloud (Anthropic managed), with a test identity granted `roles/claude.user` and nothing else. Google Cloud returns HTTP 403 when a route's permission is missing. The Python list below records each route, its permission and whether the role includes it.

```python
CASES = [
    ("POST /v1/deployments/{deployment_id}/pause", "deployments.pause", True),
    ("POST /v1/deployments/{deployment_id}/unpause", "deployments.unpause", True),
    ("POST /v1/deployments/{deployment_id}", "deployments.update", True),
    ("DELETE /v1/memory_stores/{memory_store_id}/memories/{memory_id}", "memoryStores.update", True),
    ("POST /v1/organizations/external_keys", "externalKeys.create", False),
    ("POST /v1/organizations/external_keys/{external_key_id}", "externalKeys.update", False),
    ("DELETE /v1/organizations/external_keys/{external_key_id}", "externalKeys.delete", False),
    ("GET /v1/organizations/usage_report/messages", "usageAnalytics.list", False),
    ("GET /v1/organizations/analytics/usage", "usageAnalytics.list", False),
    ("GET /v1/organizations/analytics/cost", "costAnalytics.list", False),
]
```

**Deployment rows.** Pause, unpause and update get a row each because each has its own permission. `deployments.update` authorizes only the plain `POST` on the deployment. User and Admin hold all three.

**Memory row.** Removing one memory is checked against `memoryStores.update`. Four more routes share that permission and should also be authorized: `POST /v1/memory_stores/{memory_store_id}`, `POST .../memories`, `POST .../memories/{memory_id}` and `POST .../memory_versions/{memory_version_id}/redact`.

**Encryption key rows.** Creating, changing and deleting a key registration should each fail with 403. A Viewer identity is refused as well.

**Report rows.** All three are `GET` requests, and all three should still return 403. Two usage routes share `usageAnalytics.list`, while the cost route has `costAnalytics.list`. Among the predefined roles, both permissions exist only in `roles/claude.admin`.

**Caveat.** Some routes might not be available to a given organization, so confirm feature availability before treating a failed `True` row as a role problem.